For per-session changes in Claude Managed Agents, the `agent` parameter of session creation accepts a form called `agent_with_overrides`. Normally `model`, `system` (the system prompt) and `tools` come from the agent object, where they were set when the agent was created. With this form, a session supplies replacements for those settings, and the replacements apply to that session only. The agent itself still has to exist first; in PHP it is created with `$client->beta->agents->create()`.

```php
$agent = $client->beta->agents->create(
    name: 'Coding Assistant',
    model: 'claude-opus-5-6',
    system: 'You are a helpful coding assistant.',
);
```